No single figure describes the cost of reusing cached tokens on the Claude API. The ceiling is one tenth of the input price, which is what Claude Haiku 5.5 charges (0.1x). The rate halves to 0.05x on Claude Sonnet 5.5 and Claude Opus 5.5, and halves again to 0.025x on Claude Fable 5.2 and Claude Fable 5.1. This rate is the prompt cache read price. For those four models with rates below 0.1x, refreshing the 5-minute cache during pauses can come out cheaper than the 1-hour cache duration.